The founder of a greeting-card generator cares about every wording change and wants to see each one. Her co-founder would let tuning run overnight. They need to decide how often Claude should come back to them.

The `/claude-api hillclimb` workflow, which improves a Claude app against a fixed eval in rounds, asks this once and offers three options:

- **Until plateau (recommended):** continue until the target stops improving meaningfully or a guardrail metric, one that must not get worse, regresses outside noise, then report.
- **One round at a time:** propose, run, report, ask again. This suits steering each change.
- **N rounds:** run N, report, and ask whether to continue. The user types N.

The choice is both the stopping condition and the check-in cadence, and the loop runs autonomously between check-ins. One round at a time fits the founder; until plateau fits her co-founder.